`executor.submit`, on a `concurrent.futures.ThreadPoolExecutor`, starts a slow tool's work in the background in Anthropic's Python loop for async tools on the Claude Messages API. The returned future goes in a dict keyed by the `tool_use` id, and the call is answered immediately with a `tool_result` whose `status` is `"running"`. Claude can keep working in the meantime. Quick tools skip the executor: they run inline and return a final result as for any tool call.

```python
from concurrent import futures

executor = futures.ThreadPoolExecutor()
running = {}

def start_tests(tool_use_id, package):
    running[tool_use_id] = executor.submit(run_tests, package)  # run_tests is your slow function
    return {
        "type": "tool_result",
        "tool_use_id": tool_use_id,
        "content": f"Started the tests of {package}. They are still running.",
        "status": "running",
    }
```